Four developers at a language-tutoring startup share one Ruby codebase. Amara is about to build a feature that asks Claude to write practice dialogues, and she wants the new dependency recorded in the project itself, where her teammates will pick it up, instead of living only on her laptop.

The Anthropic SDK for Ruby, which lets Ruby applications reach the Claude API, is installed by adding it to the application's Gemfile, the file in which a Ruby project lists the gems (packages) it depends on. Amara adds this line:

```ruby
gem "anthropic", "~> 2.25.0"
```

The first string is the gem's name, `anthropic`, and the second is the version constraint, `~> 2.25.0`. The project needs Ruby 3.2.0 or later to use the gem.